Data controls API: a beta API that sets a Google Cloud project's Cloud Storage buckets and, optionally, its Cloud KMS keys for Enterprise Frontier Safeguards (EFS), itself in beta on Google Cloud's Agent Platform. Calls to it go to the Claude API, even though the project's Claude traffic runs on Agent Platform. Setting a bucket does not put it into service. EFS leaves the bucket unused until the project is opted in, a step that the setup guide from the Anthropic account team describes.